The destructive-operations note in the bigquery-api skill's reference (bigquery plugin, anthropics/claude-tag-plugins) warns that certain BigQuery REST actions are irreversible. They are `DELETE` on a dataset, table, routine or model, and `WRITE_TRUNCATE`, a value of a job's `writeDisposition` setting. Before issuing any of them, the skill tells Claude to confirm the fully-qualified target and to prefer running a `dryRun` or a `SELECT` first.